Since her engineers adopted AI tools, a head of product finds that finished code sits waiting on steps designed for a slower pace. She wonders whether speeding those steps up will cost quality.

Canto, which builds with Claude, met this problem, according to CEO Wain Kellum in Anthropic's customer story. As the 3X productivity of early adopters spread through engineering, a product development lifecycle that had been very good began to get in the way, and many steps had become bureaucracy. Canto could slow engineering or speed up everything else, so it developed a new AI-driven product development lifecycle.

Kellum said Canto found that speed need not be traded for quality, with conditions: the workflows must be redesigned and AI tools must do much more of the work. That means bringing people along and completely rethinking job responsibilities and how Product and Engineering partner.